A Business Associate Agreement (BAA) with Anthropic combined with Legacy Zero Data Retention (ZDR) changes how a company sets up Enterprise Frontier Safeguards (EFS) on Claude Platform. A company with both should use EFS in a new organization. It shouldn't confirm that its current organization is free of protected health information (PHI), and this applies to the Verification Portal and to its account team alike.